**Substitution at egress: which credential kind provides it**

When does a vaulted secret get placed into an outgoing request? For one kind of credential in Claude Managed Agents (beta), the answer is at egress: the secret is substituted into outbound requests as they leave. A developer who wants this behavior stores the secret in a vault, Anthropic's managed credential store, attaches that vault to the session with `vault_ids`, and uses the credential kind named `environment_variable`.